To follow a Zoom meeting through its lifecycle, an integration can create the meeting with the Zoom REST API and hold a subscription to webhook events, so that notifications about the meeting reach its endpoint in real time. The partner-built Zoom plugin for Claude, found in Anthropic's `knowledge-work-plugins` repository, records this pairing in its webhooks subscriptions reference as a skill chain (an API-plus-webhook workflow) named REST API → Webhooks.